Marisol manages a small consulting practice. Last month she and Claude produced a client report she was proud of, after she explained her standards, laid out the structure and pasted examples. Now each new chat begins from zero, and she spends the first half hour correcting generic drafts.

Skills in Claude address this. A skill is a package of a proven way of doing a task: the standards, the structure and the examples. Marisol writes hers down once, and afterward Claude recognizes a matching situation, loads the approach and applies it automatically in any chat.

She can build one by describing the report task to Claude, which turns the description into a properly formatted skill file. Skills are available on Free, Pro, Max, Ultra, Team and Enterprise plans and need Code execution and file creation turned on.